**Q: I take it the AI impact assessment from claude-for-legal can't double as a fundamental-rights impact assessment under the EU AI Act?**

A: Correct. According to the `aia-generation` skill in Anthropic's AI Governance plugin, EU AI Act Art. 27 requires a fundamental-rights impact assessment (FRIA) for certain deployers of high-risk AI systems: public bodies, private entities providing public services, and certain creditworthiness and insurance-risk-assessment use cases. The skill has Claude check each regime for an equivalent fundamental-rights or human-rights impact assessment that is a distinct deliverable. Where a FRIA or a regime equivalent is required, Claude flags it as a separate deliverable in the recommendation and conditions, and does not treat the AI impact assessment as a substitute for it.